**Q: Is there a hard stop for a running query in the Claude Agent SDK for TypeScript? Sometimes I need to kill one outright.**

Yes, call `close()`. Version 0.2.15 of the Claude Agent SDK for TypeScript added this method to the Query interface for forcefully terminating running queries. If your editor doesn't offer `close()` on a `Query` object, check whether the installed SDK is older than 0.2.15.

That release contained one other addition, notification hook support. The two features serve separate purposes, but they share the same minimum version, so upgrading to 0.2.15 or later brings both the forceful `close()` method and notification hooks.